In a weather briefing app, the first question returns a map from a remote tool. The follow-up, "what about tomorrow?", fails with a 400 error. The follow-up code path turns out to send an older beta header, `mcp-client-2025-11-20`.

The app uses the MCP connector, a beta Messages API feature for calling remote Model Context Protocol (MCP) servers. The map now sits in the history inside an `mcp_tool_result` block. A request holding an image in such a block is rejected with a 400 under any `mcp-client` header other than `mcp-client-2026-11-21`.

Two rules fix the follow-up. The earlier assistant message goes back into `messages` exactly as it arrived, and each later request keeps the header that produced the image. In the Python SDK, every `client.beta.messages.create` call in the conversation passes:

```python
betas=["mcp-client-2026-11-21"]
```